In a car-repair diagnostic chat, the developer streams Claude's answer and builds the history entry by collecting the reasoning text and the reply text into a fresh object. It looks complete on screen, yet the stored reasoning lacks the encrypted value that a non-streamed response includes.

That value is the thinking block's `signature`, which the Claude API uses to verify that Claude wrote the block and to restore the reasoning on later requests. In a stream, the block opens with an empty signature, and the real one arrives separately in a single `signature_delta` event. Code that gathers only text events never picks it up.

Anthropic's SDKs have a final-message helper, named differently in each language, and building the message with it ensures each thinking block keeps its signature. The app then adds that message's `content` to `messages`, unchanged, as one assistant message.